A technical writer is tightening the attribute descriptions in Anthropic's Terraform provider and deletes a quoted example value that looked redundant. It seems a harmless wording change, but he wants to be sure it will not trip up a colleague later.

It can. `tfcompat`, the breaking-change check in anthropics/terraform-provider-anthropic, takes test values from attribute descriptions: quoted literals, numbers, `Available values`, and file paths. It searches using OLD, the base checkout. Removing such a value can therefore leave a path `uncovered`, meaning the tool could not test it, in the next pull request.

The tfcompat README says to run the changed checkout against itself to check. From the repository root, he passes it as both OLD and NEW:

```sh
go run -C tools/tfcompat ./cmd/tfcompat -seeds "$PWD/tools/tfcompat/seeds.json" "$PWD" "$PWD"
```

An `uncovered` finding makes the run exit with code 1.